**Step 7 of the Claude for Manufacturing `onboarding` skill: the capability profile**

The `onboarding` skill sets up the Claude for Manufacturing plugin for one plant on first run. Its Step 7 records the plant's capability profile, which has five parts: materials, processes, size envelope, demonstrated tolerance capability and certifications held. The skill instructs Claude to ask for demonstrated capability rather than aspirational capability. Its stated reason is that the profile "is the basis on which work gets declined."